**Separating internal from external content in a Claude Cowork incident review**

"Separate internal from external" is a practice for getting a better incident review draft from Claude Cowork. It adds one instruction to the prompt:

```
write an internal appendix with the suspect deploys; keep the customer doc to impact and remediation
```

A single run then produces both pieces. The appendix for your own team carries the deploys under suspicion, while the document for customers covers only impact and remediation.